**Finding out why a proxy rollout is stuck**

A refused key, or another cause of a failed update, shows up in the pod's log, so that is the place to look when a Deployment change doesn't complete. For the self-hosted Agent Proxy that Claude Code runners use in Kubernetes, open the log in either of two situations: the rollout keeps waiting instead of finishing, or the pod list shows a pod with the status `CrashLoopBackOff`.